**HIPAA-ready Enterprise offering (Claude)**

The HIPAA-ready Enterprise offering is a version of Claude for organizations that choose to process protected health information (PHI) through Claude. It includes a Business Associate Agreement (BAA), along with functionality and safeguards designed to support the organization's HIPAA compliance requirements. Only Enterprise plans can get it, whether they are self-serve or sales-assisted. Team plans can't enable HIPAA, and neither can the individual plans: Free, Pro, Max, and Ultra.